The model proxy at an online auction house is registered as an app in Microsoft Entra ID. The team building lot-description agents has written a small sidecar script that fetches Entra tokens and hands them over, and they would like to delete it.

A self-hosted Claude Managed Agents server can get those tokens itself. With `inference.provider: gateway`, set `inference.credentials.supplier` to `azure`, and the credential becomes a Microsoft Entra ID token issued to the server's own Azure identity. This supplier requires `inference.credentials.azure.scope` (`CMA_INFERENCE__CREDENTIALS__AZURE__SCOPE`), the scope that the server requests tokens for.

Build the scope from the gateway's app registration. Take either its application ID URI or its application ID, and add `/.default`:

```yaml
inference:
  provider: gateway
  credentials:
    supplier: azure
    azure:
      scope: "<application ID URI or application ID>/.default"
```

The scope has no default value.